**Q: I set out to tune my Claude app's system prompt, but in round one the analyzer suggested editing a tool description. Has it wandered off task?**

Not necessarily. In eval hill-climbing, the loop of changing an app and rerunning a fixed eval, it's fine for the analyzer subagent to propose a different lever entirely, such as a tool description or an API parameter, instead of another wording of the same sentence. Finding out where the headroom lies can be worth a round, especially early on.

Two limits still hold. The lever has to be within the agreed scope and not on the off-limits list. The change should also be large enough for the eval to detect above its noise floor, the run-to-run variation in score.